Gradient Labs chose to concentrate on financial services instead of building a generic customer support automation product. Anthropic's case study explains that the company had a deep understanding of regulatory requirements in that sector, including detecting vulnerable customers and preventing unauthorized financial advice. This knowledge allowed Gradient Labs to build appropriate guardrails into its platform from the start.